**Decision guide: does your Claude Managed Agents tool loop need a record of calls?**

This guide covers sessions created with async tools (`async_tools={"type": "enabled"}`), in which the agent continues working while tool calls run.

**Why duplicates happen.** More than one idle event can name the same call, including a call your client has already started. Reconnection adds another chance to meet a call twice: streams can drop, the server can end one without an error after several minutes with no event, and the client then reconnects and reads the history for what it missed.

**Are you starting from the reference loop?** The "Reference: Custom Tool Loop" in the Python and TypeScript READMEs works with async tools. It does not, however, remember which calls have started or what they returned.

- *Your tools are safe to repeat.* You can use the reference loop without adding a record.
- *Your tools are not safe to repeat.* Add a record so that each call runs once.

**What goes in the record, and when?** Two writes are needed per call. The event ID is written before the tool starts, and the result is written before it is sent.

**Where does it live?** It belongs in storage that outlives the client process. A record held only in memory disappears when the client restarts.

**Which idle ends the loop?** The idle-break gate, the rule for leaving the read loop, stays as it was without async tools: continue reading at `requires_action` and stop at any other idle.